**Troubleshooting: nowhere to put `cache_control` in the Go or Java tool runner**

*Applies to:* the beta tool runner in the Claude Go SDK and Java SDK. The runner executes tools and wraps each output in a `tool_result` block for Claude.

**Symptom.** You want prompt caching on a tool's output but cannot find a way to set `cache_control` on the `tool_result` block.

**Cause.** Neither runner currently lets you set that field on the outer block. In both languages the marker goes on the inner content that your tool returns.

**Fix in Go.** Look at the handler passed as the third argument to `toolrunner.NewBetaToolFromJSONSchema`, after the name and description. That function returns the tool and an error. The handler takes a `context.Context` and your input type, and it returns a content union with an error. Fill the union's `OfText` field and set `CacheControl` there:

```go
func(ctx context.Context, input SearchDocumentsInput) (anthropic.BetaToolResultBlockParamContentUnion, error) {
	return anthropic.BetaToolResultBlockParamContentUnion{
		OfText: &anthropic.BetaTextBlockParam{
			Text:         fmt.Sprintf("Found 3 documents matching: %s", input.Query),
			CacheControl: anthropic.NewBetaCacheControlEphemeralParam(),
		},
	}, nil
}
```

`SearchDocumentsInput` stands for your own input struct.

**Fix in Java.** If the tool returns `BetaToolResultBlockParam.Content.ofString()`, switch to `ofBlocks()`. Wrap a text block with `Block.ofText` and give its builder an ephemeral cache control. Here `largeResult` is the string the tool produced:

```java
return BetaToolResultBlockParam.Content.ofBlocks(List.of(
    BetaToolResultBlockParam.Content.Block.ofText(
        BetaTextBlockParam.builder()
            .text(largeResult)
            .cacheControl(BetaCacheControlEphemeral.builder().build())
            .build())));
```

Both fixes change only the tool's return value. The code that creates and drives the runner stays as it was.